**Cross-platform and Windows-only controllers in the Zoom Meeting SDK: a comparison**

A controller in the Zoom Meeting SDK is a singleton that groups one set of features and is returned by a getter on the meeting service. The Zoom plugin's hierarchy guide sorts controllers into those available on all platforms and those available only on Windows. The split falls between the basics of a meeting and many of the features built around them.

Core media and records are cross-platform:

| Controller | Getter | Covers |
|---|---|---|
| `IMeetingVideoController` | `GetMeetingVideoController()` | Video on/off, spotlight, pin, virtual background |
| `IMeetingAudioController` | `GetMeetingAudioController()` | Mute/unmute, VoIP, audio device selection |
| `IMeetingShareController` | `GetMeetingShareController()` | Screen/app sharing, share settings |
| `IMeetingChatController` | `GetMeetingChatController()` | In-meeting chat, file transfer |
| `IMeetingRecordingController` | `GetMeetingRecordingController()` | Local and cloud recording |
| `IMeetingRawArchivingController` | `GetMeetingRawArchivingController()` | Raw archiving for compliance |

Sharing illustrates the divide. Starting a share is cross-platform, but drawing on shared content needs the Windows-only `IAnnotationController` (`GetAnnotationController()`), and controlling shared content remotely needs the Windows-only `IMeetingRemoteController` (`GetMeetingRemoteController()`). Also limited to Windows are `IMeetingUIController` (`GetUIController()`), which controls the SDK UI window and customizes the toolbar, and `IMeetingIndicatorController` (`GetMeetingIndicatorController()`), for UI indicators and status.

Chat shows a similar pattern. Messages and file transfer work across platforms, while the other engagement tools are Windows-only: webinar Q&A through `IMeetingQAController` (`GetMeetingQAController()`), polls and quizzes through `IMeetingPollingController` (`GetMeetingPollingController()`), emoji reactions through `IEmojiReactionController` (`GetMeetingEmojiReactionController()`), the collaborative whiteboard through `IMeetingWhiteboardController` (`GetMeetingWhiteboardController()`), and in-meeting document sharing through `IMeetingDocsController` (`GetMeetingDocsController()`).